Running the model at a provider other than Anthropic is possible in just one of the three ways to host Claude Managed Agents. It is the one where you take on both the tool sandboxes and the service (API, agent loop, storage), and its name is self-hosted Managed Agents. Taking on the sandboxes alone, with Anthropic still running the service and the model, is called self-hosted sandboxes. Hosting nothing at all is the default, cloud sandboxes.